Standing in a taxi line after landing, an auditor realizes he does not remember where his hotel is, and he knows the front desk may ask for his reservation code. He uses Otto Travel, the business travel plugin from the Claude marketplace, so he can ask for both in Claude. The plugin's listing describes "Trip details on demand" and gives three examples of what that covers: flight times, hotel addresses and confirmation numbers. The auditor asks Otto for the hotel's address and the confirmation number, and he can ask for his return flight time the same way. The tools listed for Otto Travel include `get_bookings` and `get_booking_detail`.